**`Ctrl+X` on a group header**

`Ctrl+X` pressed on a group header in Claude Code's agent view deletes every session in that group after you confirm, except any that Claude Code refuses to delete. Deleting doesn't remove the conversation transcript, which stays on your local machine and is available through this shell command:

```bash
claude --resume
```

Agent view, opened with `claude agents`, lists background sessions and is in research preview.